Progress updates are not meant to carry exact text. These notes, which supported Claude models such as Claude Fable 5.2 write between tool calls, are short, and the text that an app receives through the beta Messages API setting `thinking.display: "updates"` is a summary of the note. When people need precise content partway through a task, code for instance, define a custom tool that sends a message and give it to Claude.